While a long build prints progress lines in an application's shell, those lines do not flow to Claude as they appear. Delivery happens when the application makes its next Claude API request and includes a `tool_result`, the block that carries a tool call's output. This is the "no streaming" limitation of the bash tool, the client tool through which Claude asks an application to run shell commands.